**Custom connectors: adding an organization's remote MCP server to Claude**

Organization settings > Connectors is where an Owner registers an organization's own remote MCP server, such as an NAIC data source, with Claude. The Owner chooses Add > Custom > Web and enters the server URL, a step that is done once. Each user then has two steps of their own: connect the server from their connectors, and turn it on from the + menu in the conversation.